**How a program officer might word the request**

A program officer wants to find thin logic in a youth mentoring program before an evaluation conversation. The message to Claude opens with the facts: the program pairs high schoolers with adult mentors, they meet weekly for a year, and the aim is higher graduation rates. Next comes the request for the theory of change, with arrows between the boxes that can be clicked to show the assumption each one rides on. The final words ask where the weak links are. Together these parts form an example prompt for Claude's interactive theory-of-change diagram in chat.